# `middle_click` and `mouse_move` compared

Both `middle_click` and `mouse_move` belong to the `browser` toolset in the Claude beta Messages API, and both act with the pointer. They differ in what they do and in how their destination can be given.

| | `middle_click` | `mouse_move` |
|---|---|---|
| Action | Performs a middle-click | Moves the pointer and does not click |
| Destination | A viewport coordinate, or an element by reference | A viewport coordinate |
| Input type | `BetaBrowserMiddleClickInput` | `BetaBrowserMouseMoveInput` |
| Config type | `BetaBrowserMiddleClickConfig` | `BetaBrowserMouseMoveConfig` |
| Block type | `BetaBrowserMiddleClickToolUseBlock` | `BetaBrowserMouseMoveToolUseBlock` |

A viewport coordinate is a point measured in viewport pixels, the same frame as a full-viewport screenshot. An element reference, such as "ref_7", comes from an earlier `read_page` or `find` result. Of the two tools, only `middle_click` is described as accepting a reference.

The config types hold a tool's config overrides, and other browser tools have them too. `navigate` has `BetaBrowserNavigateConfig`, `new_tab` has `BetaBrowserNewTabConfig`, and `read_console` has `BetaBrowserReadConsoleConfig`.

On the outer structure of the call, the two tools agree. Each block has `type: "tool_use"` (the default value), an `id` string matching `^[a-zA-Z0-9_-]+$`, the tool's `name`, its tool-specific `input`, `toolset_name: "browser"` and an optional `caller`. The blocks for `list_tabs`, `navigate`, `new_tab` and `read_console` use that layout as well.